The `display_name` field sets an explicit display name when the Skills API creates a custom skill, a self-authored `SKILL.md` directory, for Claude Managed Agents (beta). Java and PHP spell it `displayName`; C# and Go spell it `DisplayName`. Its length limit is 255 characters, and the value need not be unique in the workspace. The field is optional: leaving it out makes the `name` field in `SKILL.md` the display name.